**Tracing who delegated a self-hosted Claude Code session**

To learn who started a Claude Code session on your own infrastructure, which environment's secret let its runner in, and who created that secret, a service reads one nested object in the signed session token. The outer layer is the session's creator, either a user or the organization's service identity, so finding that creator takes no walking through the nesting. The object is the `act` claim of the JWT in `CLAUDE_CODE_SESSION_ACCESS_TOKEN`, and the creator sits at `act.sub`. Self-hosted environments are a public beta for Team and Enterprise plans.